`anthropic.BetaMessageNewParams` carries everything that a compaction request needs in the Anthropic Go SDK: the model id, the output limit, the beta name, the compaction edit and the conversation history. Compaction is a beta feature of the Claude API, so the struct is passed to `client.Beta.Messages.New`. This example targets Claude Opus 5.6.

```go
params := anthropic.BetaMessageNewParams{
    Model:     "claude-opus-5-6",
    MaxTokens: 16000,
    Betas:     []anthropic.AnthropicBeta{"compact-2026-01-12"},
    ContextManagement: anthropic.BetaContextManagementConfigParam{
        Edits: []anthropic.BetaContextManagementConfigEditUnionParam{
            {OfCompact20260112: &anthropic.BetaCompact20260112EditParam{}},
        },
    },
    Messages: []anthropic.BetaMessageParam{ /* ... */ },
}

resp, err := client.Beta.Messages.New(ctx, params)
```